# Server first, then each sandbox environment

A hardware startup has agents that run firmware test scripts in two environments on Kubernetes, using self-hosted Claude Managed Agents. To save time, a developer suggests launching every Helm command at once. The order is fixed, though: the sandbox chart is upgraded only after the server chart upgrade succeeds.

Upgrading the sandbox chart restarts the dispatcher, the component that manages sandboxes, which was stopped earlier in the maintenance window:

```bash
helm upgrade cma kubernetes/chart --namespace cma -f cma-values.yaml --wait
```

This runs once per environment, with that environment's Helm release name, namespace and sandbox values file in place of `cma`, `cma` and `cma-values.yaml`. The startup runs it twice.

One kind of cluster is an exception. On GKE 1.36.3-gke.1767000 or later with sandboxes on the `v1alpha1` API, separate steps specific to the GKE version apply instead of this command.